**Worked Example: From a Target List to Drafted Outreach with the Lusha Plugin for Claude**

Suppose a sales representative has added the Lusha plugin from the Claude marketplace and wants to reach operations directors at logistics companies. Four of the plugin's components cover the job.

**Step 1: build the list.** The representative asks, "find me operations directors at logistics companies". This follows the pattern "find me [title] at [company type]", which the prospect component is meant for. It builds a targeted list of contacts or companies from Lusha and returns verified phone numbers alongside emails.

**Step 2: write the positioning brief.** Next comes a request to build a positioning brief, which is the job of outreach-research. The brief records what the representative's company sells, to which personas (types of buyer), with what proof and against which competitors. It is reusable, and the same component is used when the brief needs a review or an update.

**Step 3: draft the messages.** The outreach-sequence component writes personalized B2B outreach for contacts the user already has, which here are the contacts from step 1. Its inputs are the outreach-research brief plus Lusha buying signals. It drafts Email 1, optional Email 2 and 3, and LinkedIn copy.

**Step 4: keep the contacts.** With save-or-export, the representative can save Lusha contacts or companies from the conversation to a Lusha Workspace table. The alternative is an export to the user's CRM (customer relationship management system), which may be Salesforce, HubSpot or another supported CRM.